`.claude/multi-agent-swarm.local.md` is the settings file of the multi-agent-swarm plugin for Claude Code. Its YAML frontmatter has seven fields, and `dependencies` is a list. The markdown body below the frontmatter carries the agent's task assignment. The plugin-dev toolkit's sample file begins like this:

```markdown
---
agent_name: auth-implementation
task_number: 3.5
pr_number: 1234
coordinator_session: team-leader
enabled: true
dependencies: ["Task 3.4"]
additional_instructions: "Use JWT tokens, not sessions"
---

# Task: Implement Authentication
```

In that sample the body continues with Requirements, Success Criteria and Coordination headings.